Operators who need to see logs, follow traces or measure usage in Claude Managed Agents will find all three under observability. Those who want events delivered to their own endpoint turn to a different feature: they register the endpoint, check which event types are supported, and verify signatures with HMAC. That second feature is webhooks.